**Fact check: four statements about speed and caching on the Claude API**

**"Telling Claude that time matters speeds it up for free."** Not on Anthropic's physics test. Claude Opus 5.5 worked 70 internal research-level problems adapted from CritPt on September 24, 2026. The agent received an elapsed-time clock and this sentence:

```text
Time matters here: do not spend time that can be avoided, and the earlier a correct result is obtained, the better.
```

A single agent saved 7% of its time and 4% of its cost on the typical (median) problem, and it lost 3.0 points of score (95% interval 0.4 to 5.6 lower). For a team led by an agent that can start helpers, typical time shifted by no more than 3%, with no clear score change.

**"Average time fell 14%, so most problems ran that much faster."** False. The figure traces to a single outlier, where the agent without the time cues ran code for about 30 minutes per attempt. Across the other problems, the average was about the same either way.

**"The `hillclimb` command chose the cache setup for tau2-bench retail."** It was a different command of the Claude API skill, `cost-optimize`. In an earlier run it placed one prompt cache breakpoint on the system prompt and another on the latest message.

**"Caching lowered accuracy on that benchmark."** Not established. With Claude Sonnet 5 at default effort on September 8, 2026, uncached runs passed 79.2% of the 114 tasks and cached runs passed 76.0%. Each cached run did land at or below each uncached one. Yet the difference was fewer than 4 tasks, and repeats of the cached configuration on different days passed anywhere from 85 to 93, so the change was too small to measure with that sample.